**Why attaching many documents re-caches the whole conversation**

A user attaches 25 documents to a single message in a cached Messages API conversation, and the API writes the entire conversation to the cache again instead of reading the earlier turns. Every document occupies its own content block, and the new question and Claude's prior reply add to the count. Together they push the text cached on the last turn out of reach. The limit responsible is that prompt caching checks only the final 20 content blocks of a request, so adding 20 or more at once breaks the lookup.